**Interview Question: What Does This Upload Promise, and What Does It Not?**

The candidate is shown Java code that uses the Claude Files API through the Claude Java SDK, version 2.56.0 or later, with no beta header.

```java
FileMetadata temporary = client.files().upload(
    FileUploadParams.builder()
        .file(Paths.get("/path/to/doc.pdf"))
        .expiresInSeconds(86400L)
        .build());
System.out.println(temporary.id() + " " + temporary.expiresAt());
```

**Opening prompt:** *When does the file expire?* A strong answer does the arithmetic: 86,400 seconds is one day, and counting begins at the upload.

**Follow-up 1:** *Twenty hours in, the user wants another week. What do you update?* Nothing can be updated. `expiresInSeconds` is chosen when the file is uploaded and stays as it was chosen, so the lifetime has to be planned beforehand.

**Follow-up 2:** *What if the `expiresInSeconds` line is removed?* The upload remains valid, because an expiry is optional. `expiresAt()` returns an `Optional`, and for a file without an expiry that `Optional` is empty. Good candidates mention handling the empty case rather than assuming a value.

**Follow-up 3:** *Can we tell people that the data is gone after a day?* Not on the strength of this code. The effect to count on is that a message referencing the expired file fails. Expiry is not a guaranteed-deletion control, and the candidate should say that the File expiration section of `https://platform.claude.com/docs/en/build-with-claude/files.md` needs reading before expiry is relied on for data handling.

Weak answers treat the expiry as editable or equate "expired" with "erased".